"We've signed the paperwork with our cloud provider, so patient data is fine, right?" asks an engineer at a medical-billing vendor. The vendor drafts claim notes with Claude for its client practices and wants retained prompts kept in its own bucket.

The feature in question is Enterprise Frontier Safeguards (EFS) on Claude models on Google Cloud (Google managed), a beta that Google Cloud labels Preview. The answer is no. EFS must not be used for traffic that includes protected health information (PHI), and a Business Associate Agreement (BAA) with the cloud provider doesn't change that.

A second rule concerns a different agreement. If the vendor has a BAA with Anthropic, EFS is not currently available for its organization on this platform. The engineer therefore checks two things separately: whether the requests contain PHI, and whether the company holds a BAA with Anthropic.